After a server-side fallback, an application may prefer to carry on with the model that just answered. A Claude message thread (beta, header `message-threads-2026-08-12`) stores a Messages API conversation for one model only, so the switch requires a new thread. Its create request omits the `fallbacks` field and sets `model` to the fallback model. Read that model from the earlier response, where it appears under `usage.iterations` in the `fallback_message` entry.